**Where a bundle's credentials can end up**

A credential that you add for Claude Code sessions on self-hosted runners can cover more sessions than those. A Claude Tag bundle can extend to sessions started at claude.ai/code and to cloud sessions in Anthropic-hosted environments, and in those hosted environments the request hook from your self-hosted Agent Proxy (public beta) does not run. So check the bundle's reach before adding a credential or reusing a bundle that already exists. The control that gives it this reach when turned on is the **Everywhere** switch.